**Rows of `data` in Get Cost By Dimension**

`data` is the array of rows in a response from Get Cost By Dimension (`GET /v1/organizations/analytics/cost`), a beta endpoint of the Claude API. In the example response, a row has four members: a `cost` object, a `group` object holding the row's dimension values, and the timestamps `starting_at` and `ending_at`. The row below shortens `group` to a single key:

```json
{
  "cost": {
    "amount": "41280.000000",
    "currency": "USD",
    "list_amount": "51600.000000",
    "requests": 128
  },
  "ending_at": "2026-10-01T00:00:00Z",
  "group": {
    "product": "chat"
  },
  "starting_at": "2026-09-01T00:00:00Z"
}
```